**Q: Okay, I just registered a custom GitHub App for the Claude Code GitHub Action, which we're running through our cloud provider. I thought registering was the whole job, but is there more?**

Three tasks remain after registration. Generate a private key and keep the `.pem` file that downloads. Note the App ID from the app's settings page. Then install the app on the repository where the Claude Code GitHub Action runs. The key and the ID become two repository secrets: `APP_ID` holds the GitHub App's ID, and `APP_PRIVATE_KEY` holds the contents of the `.pem` file. You add them alongside the secrets for your cloud provider, whether that is Amazon Bedrock, Google Cloud's Agent Platform, or Microsoft Foundry. These two app secrets are needed only with a custom app.